To give people a reference point as they work out how AI products fit into their daily work, and to show where use is most concentrated, Anthropic released usage data on a new product with quickly evolving uses. The company cautioned that the data was one snapshot and said it planned further publications as usage grows and shifts. The study in question is its May 2026 analysis of Claude Cowork.